**Q: My teammate built an eval for our Claude-powered support bot over the weekend. The test cases look realistic. Is there any reason I need to read them before we use the score for a release decision?**

Yes. An eval consists of input examples, a way to run the app on them, and a way to grade each output. The person relying on the score should review and sign off on two of those parts: the inputs and the grading method. Dozens of plausible-looking inputs and a sensible-looking rubric, produced without that review, make an eval that nobody trusts. Read the cases and confirm that they are the ones you care about. Then look at the grading and confirm that it measures the right thing.